Priya is building an internal dashboard that reads Claude Code's streamed output while a long refactoring job runs. The job hands parts of the work to subagents, the helper agents that a session launches, and she wants the stream to carry what those helpers write and think as well.

Claude Code 2.1.211 added an option for this. It includes subagent text and thinking in stream-json output, and it can be turned on in two ways:

- the command-line flag `--forward-subagent-text`
- the environment variable `CLAUDE_CODE_FORWARD_SUBAGENT_TEXT`

Priya controls the command that launches Claude Code, so she adds `--forward-subagent-text` to it. A colleague who configures jobs through their environment can use `CLAUDE_CODE_FORWARD_SUBAGENT_TEXT` instead. Either way, the setting concerns stream-json output, and it needs Claude Code 2.1.211 or later.